**Picking a header by platform and by how tools are supplied**

A developer calling Claude on Bedrock Mantle or Vertex who wants to add or remove tools between turns has a single option. Tools are named by reference there, and the beta header to send is `mid-conversation-tool-changes-2026-07-01`. Supplying a tool by value, as a complete definition, takes the other header, which handles references as well: `inline-tools-2026-09-15`. Both headers turn on the mid-conversation tool changes beta, which requires a supported model such as Claude Sonnet 5.6 and excludes Claude Sonnet 5.